**The zoom-apps-sdk skill and the SDK it documents**

Anthropic's knowledge-work-plugins repository on GitHub contains a partner-built Zoom plugin for Claude, and one of that plugin's skills is `zoom-apps-sdk`. It is a reference skill for developers building web apps that run inside Zoom itself: in meetings, in webinars, in the main Zoom client, or in Zoom Phone. Its front matter sets `user-invocable: false`. The skill's own instruction is to prefer the `choose-zoom-approach` skill first and to route to `zoom-apps-sdk` afterward for four topics, which are the Layers API, Collaborate Mode, in-client OAuth, and runtime constraints.

The skill declares a list of trigger phrases. Among them are product terms ("zoom app", "in-meeting app", "zoom mail"), feature names ("layers api", "immersive mode", "camera mode", "collaborate mode", "in-client oauth"), setup and symptom phrases ("domain allowlist", "blank panel"), and identifiers from code ("runningContext", "zoomSdk"). For authentication flows, it sends the reader to a different skill, zoom-oauth.

Its subject is the Zoom Apps SDK, a JavaScript library published on npm as `@zoom/appssdk`. The SDK gives APIs to web apps that run in Zoom's embedded browser, and the skill counts more than 100 methods. Several API groups cover an app's everyday work. Context APIs return information about the meeting, the user and the participants. Meeting Actions share the app, invite participants and open URLs. Media Controls deal with virtual backgrounds, camera listing and recording control. UI Controls expand the app, raise notifications and pop it out. Events let the app react to meeting state, participants, sharing and more.